**Q: Planning an agent project on Claude Managed Agents. Our workspaces use EFS, so what should I check before committing to the design?**

Check two things, because Enterprise Frontier Safeguards (EFS, in beta) supports Claude Managed Agents only in part.

First, confirm that your workspace can run sessions, since only some workspaces that use EFS can. Second, account for where session data lives. Anthropic stores each session's data, prompts and responses included, and EFS doesn't cover it. Sessions therefore aren't eligible for Zero Data Retention (ZDR), even when they run in an EFS workspace.